**Where a Plugin's skill appears in the Create Plugin response**

A skill named `review-pr` shows up in the sample HTTP 200 response to `POST /v1/organizations/plugins` as an object with three keys, `description`, `name` and `type`:

```json
{
  "description": "description",
  "name": "review-pr",
  "type": "skill"
}
```

That object sits in an array on the returned Plugin object, and the array's field name is `components`. The request is Create Plugin, part of the Plugins API for Claude Enterprise organizations; neither Claude Platform (Claude Console) organizations nor organizations with HIPAA readiness enabled can call it.